# Worked example: reviewing a GitLab merge request that adds skills

A developer must review merge request 42 in a GitLab repository. It adds SKILL.md files under `.claude/skills` for a project that calls the Claude API. The developer uses Claude Code 2.1.234.

**Step 1: start from the merge request.** The developer gives the merge request's URL to the `--worktree` flag. Claude Code 2.1.233 (August 14, 2026) added GitLab merge request URL support to that flag and to the `claude agents` view. Merge requests display there as `!N`, so this one reads `!42`.

**Step 2: check the skill files.** The developer runs `claude plugin validate`. Version 2.1.233 extended the command to a bare `.claude/skills` directory, where it reports each SKILL.md file with frontmatter that fails to parse. One file is reported, and the developer asks the author to fix it.

**Step 3: load API reference material.** The session loads the built-in `claude-api` skill. Before 2.1.234 (August 17, 2026), loading it cost about 200k+ tokens of context. That release cut the cost to about 25k tokens by loading the reference docs on demand.

**Step 4: consider cached pages.** The review uses the WebFetch tool on a URL whose content is being edited. WebFetch keeps a session URL cache with a default TTL (time to live) of 15 minutes. A different lifetime is set with the `CLAUDE_CODE_WEBFETCH_CACHE_TTL_MS` environment variable, which 2.1.233 introduced without changing that default.